No exception, so print "ready to connect": that is the logic of a cruise line's packaging script, which uploads a zipped plugin collection for a Claude Enterprise dry run. One day it approved an archive that the service could not read at all.

The Plugins API's `validate_archive` and `validate_repository` endpoints put content problems in the report and do not turn them into HTTP errors. Even an unreadable archive or repository yields a successful request whose report says `valid: false`. The script has to look at that field. In Python:

```python
import anthropic

client = anthropic.Anthropic()

with open("marketplace.zip", "rb") as archive:
    report = client.organization.plugin_marketplaces.validate_archive(archive=archive)

if not report.valid:
    raise SystemExit("marketplace content is not valid")
print("ready to connect")
```

`valid` is `true` when `marketplace.json` is well-formed and `plugin_errors` is empty. The call needs an Enterprise Admin API key with `read:plugins` or `write:plugins`.